**`tool_result` blocks must stand alone in replies to programmatic calls**

`tool_result` is the content block that returns a tool's output to the Claude API. While programmatic tool calls are pending, it is the only block type allowed in the `user` message that answers them. Programmatic calls are those made by Claude's code in the code execution container (tool version `code_execution_20260120` or later). A `text` block makes such a message invalid wherever it sits, including after the results. Replies to regular client-side tool calls are not bound by this rule and may carry text following the tool results.